A financial model template that covers the Income Statement, Balance Sheet and Cash Flow Statement is called a 3-statement model template. When a user of Claude's Pitch Agent plugin asks to have a model template filled out, one included component is meant for the request. Its listed job is to complete, populate and fill out templates of that kind, and its name is `3-statement-model`.